Log when each Claude API request begins, group the requests by the prompt prefix they have in common, and look at the intervals between those start times. Idle time after a response ends is the wrong thing to measure, because a cache entry's clock also runs during generation. The interval from one start to the next, called the start-to-start gap, is what decides whether the prompt cache TTL (time-to-live) should be 5 minutes or 1 hour.